# Troubleshooting Claude Code configuration with the messages from 2.1.326

These entries describe messages that Claude Code 2.1.326 (November 16, 2026) improved. If what you see matches the older behavior, check your version with `claude --version`.

**A settings file or `.mcp.json` has broken JSON.**
In 2.1.326 the error began giving the line and column. Open the file at that position to look for the mistake.

**A command answers "Unknown command".**
Some commands are off for your provider, for your sign-in, or because of an environment variable such as `DISABLE_TELEMETRY`. Before 2.1.326 these were reported as unknown. The release made them say why they are off, so read the reason before assuming that you mistyped the name.

**Claude stopped and you suspect a hook.**
Look at the colors in the transcript. The release changed hook failures from grey to red and showed a hook that stops Claude in yellow. The reason was placed under the entry.

**`/doctor` shows nothing for a long time.**
Earlier versions stayed silent until the full report was ready. Version 2.1.326 changed `/doctor` to share its findings as it works.

**A settings change uses up much of the context.**
In the terminal, `/update-config` dropped from 93,000 tokens of context to about 13,000 in this release. A rejected settings edit was also changed to quote only the settings that were changed, so the message points at the part of the edit you need to reconsider.